**`allowWrite` entries for missing or protected paths**

An entry in Claude Code's `sandbox.filesystem.allowWrite` list, which names extra paths where sandboxed commands can write, has no effect on Linux and WSL2 when the path doesn't exist yet. Create the path first. For instance, `/tmp/build` has to exist before its entry lets a sandboxed build write there. A separate case is a file at a path that the sandbox protects: to change such a file, edit it yourself.